Claude Security uses the context that a team supplies when it weighs what is important. Anthropic's changelog entry of October 21, 2026, which announced the continuous-scanning beta, put it this way: "The context your team adds helps it decide what matters." The same version follows repositories as code changes and stays on every finding until a fix is made.